`updated_at` and `archived_at` are date-time fields on a Managed Agents memory store in the Claude API beta on Amazon Bedrock. The first records when the store was last changed, and archiving the store also sets it, but only the first time. The second records when the store was archived and is null if that hasn't happened.

```json
{
  "archived_at": null,
  "updated_at": "2026-03-15T10:00:00Z"
}
```